Careful about resources, the author of a Go photo-archive organizer lists the tools of a local MCP server, wraps them for Claude and hangs up on the server immediately, reasoning that the list is all that was needed.

That is too early. When an MCP session supplies tools to the Anthropic Go SDK's beta tool runner, the session has to stay open until the runner is done. Open it and defer the close in the function that also runs the runner:

```go
mcpClient := mcpsdk.NewClient(&mcpsdk.Implementation{Name: "my-app", Version: "1.0.0"}, nil)
session, err := mcpClient.Connect(ctx, &mcpsdk.CommandTransport{Command: exec.Command("mcp-server")}, nil)
if err != nil { log.Fatal(err) }
defer session.Close()
```

`mcpsdk` is an alias for `github.com/modelcontextprotocol/go-sdk/mcp`. Each tool made by `mcp.NewBetaTool(mcpTool, session)` is handed this same session, and `defer` postpones `session.Close()` until the surrounding function returns, after the organizer's run has finished.